Model IDs on Claude Platform on AWS are written exactly as they are on the first-party Claude API. Examples are `claude-opus-5-6` and `claude-sonnet-5-6`, each a bare string with no provider prefix in front. Amazon Bedrock follows a different convention and puts `anthropic.` before its model IDs, but that prefix does not belong in a request to Claude Platform on AWS, the Anthropic-operated access to Claude through AWS infrastructure.